A web developer moving from JavaScript to TypeScript wants to write the function that processes each incoming message, but he doesn't know its arguments or where the types come from.

The listener-creator skill in Anthropic's Email Agent Demo shows both in its template for a listener, a file in `agent/custom_scripts/listeners/` that reacts to email events:

```typescript
import type { ListenerConfig, Email, ListenerContext } from "../types";

export async function handler(email: Email, context: ListenerContext): Promise<void> {
  if (!email.from.includes("example@email.com")) return;
  await context.starEmail(email.messageId);
}
```

The exported `handler` is async and returns `Promise<void>`. Its first argument is the `Email`, and its second is the `ListenerContext`, which provides actions such as starring. All three types, including `ListenerConfig` for the `config` object, are imported from `"../types"`.